The **Enforce verdicts** setting gives Owners a manual way back after the Inference hooks circuit breaker trips and stops enforcement because of sustained failures at the AI security server. An Owner may switch it on again at any time. One side effect needs attention: when an Owner changes the configuration, the automatic checks in which Anthropic tests whether the server has recovered come to a stop. Inference hooks exist only for Claude Enterprise organizations.